Selling one product on three clouds pushes a small team to look for a single model that behaves alike everywhere. Their furniture-assembly helper looks up a part number, considers what came back, and then fetches the matching diagram. It has to run on Claude Models on Google Cloud (Google managed), Microsoft Foundry (hosted on Anthropic) and Microsoft Foundry (hosted on Azure). Today it uses Claude Sonnet 4.6.

The step of considering each result is interleaved thinking, Claude's reasoning between tool calls. Claude Sonnet 4.6 has it through the Messages API on the Google-managed platform and on Anthropic-hosted Foundry, but the Azure-hosted Foundry list leaves that model out.

Claude Sonnet 5.6, Claude Sonnet 5.5 and Claude Sonnet 5 have interleaved thinking available through the Messages API on all three platforms. Any of them covers every deployment of the helper.